Picture two Go programs that each return to a container from an earlier Claude API request. The first built a deck with the `pptx` Agent Skill, so it has to resend its skill list together with the id. The second ran plain code execution and has only the id to send. With the Anthropic Go SDK, the first sets `OfContainers.ID` beside the unchanged `Skills`, and the second uses `OfString`.

```go
deckContainer := anthropic.MessageCreateParamsContainerUnion{
    OfContainers: &anthropic.ContainerParams{Skills: skills},
}
deckContainer.OfContainers.ID = anthropic.String(id)

plainContainer := anthropic.MessageCreateParamsContainerUnion{
    OfString: anthropic.String(id),
}
```